**Operator service account versus Admin API credential in Linked billing**

An app's operator service account authenticates two Linked billing calls in Claude Platform OAuth: the status check (`GET /v1/user_profiles/{id}`) and the unlink endpoint (`POST /v1/user_profiles/{id}/unlink`). Its access token comes from Workload Identity Federation and must be issued through a federation rule that grants `workspace:developer`, the default scope. An Admin API credential does a separate job: it reads customers' usage from the Usage and Cost Analytics API. Claude Platform OAuth is a Beta Service, so its endpoints, parameters, and behavior can change.